A 404 from the Security posture results endpoint, together with no Security posture events in the Activity Feed, is the expected Compliance API behavior for certain organization types. It occurs when the organization is a Claude Console organization, and it occurs when the organization's plan is something other than Claude Enterprise. In both cases the feed records nothing for Security posture and the endpoint gives no control results. The plan and organization type are therefore worth checking when both kinds of data are missing.